**Worked Example: One Finding in Claude Security, from Scan to Ticket**

Suppose a team uses Claude Security, Anthropic's vulnerability scanning product, and tracks its work in Jira. This example follows a single hypothetical finding.

*The scan.* The team connects its GitHub repository, and Claude Security scans it with Claude Mythos 5.1. The scan turns up a possible vulnerability.

*The check.* Before the team sees anything, the finding goes through an adversarial verification pass, in which Claude challenges its own result. Every finding gets this treatment. Anthropic says the step brings more real issues to the surface and cuts the analyst time wasted on false positives.

*The report.* The validated finding arrives with a confidence rating. It describes the vulnerability, explains why it matters, and includes a recommended patch intended to keep the structure and style of the existing code.

*The handoff.* A webhook sends the finding to Jira. Webhooks could equally deliver it to Slack or any other ticketing system, and the team could export results as CSV or Markdown for tracking and audit.

*The decision.* An engineer opens the finding in Claude Code on the web and works on the fix with the models available in the account. A person has to review and approve the patch, as with every Claude Security patch. Anthropic warns that Claude can make mistakes and that proposed patches should always be reviewed before they are applied, especially for critical systems.

*The alternative.* If the team instead dismisses the finding and documents that, the dismissal carries forward, and the triage decision stays visible wherever the team works.